**Writing a cleanup job in Python. Are listing and retiring done the same way for Claude's WIF issuers as for service accounts?**

Yes, the two Workload Identity Federation (WIF) resources follow one pattern in the Python SDK. `list(limit=20)` returns something you loop over with `for`, and `archive()` takes the resource ID and returns the object with its `archived_at` field.

```python
client = anthropic.Anthropic()

for account in client.organization.service_accounts.list(limit=20):
    print(f"{account.id}: {account.name}")
for issuer in client.organization.federation.issuers.list(limit=20):
    print(f"{issuer.id}: {issuer.name}")

account = client.organization.service_accounts.archive("svac_01ABCDEFabcdef0123456789XY")
issuer = client.organization.federation.issuers.archive("fdis_01ABCDEFabcdef0123456789XY")
print(account.archived_at, issuer.archived_at)
```

Service account IDs begin with `svac_` and issuer IDs with `fdis_`. The job needs an `org:admin` OAuth token, because these Admin API endpoints don't take Admin API keys.